**How a skill updates a claude-for-manufacturing quality register row**

In the claude-for-manufacturing plugin (repository anthropics/claude-plugins-official), each NCR has one row in the quality register, stored as an `ArtifactData` document in `ncrs` under a key of the form `<site>_<ncr_ref>`. Two skills share that row: `ncr-writeup`, which writes the NCR fields, and `root-cause-capa`, which drafts the 8D and adds the investigation fields. An update rewrites the whole row, because `ArtifactData` `set` replaces the document. The quality register record contract therefore prescribes this procedure.

1. Read the existing row before writing anything.
2. Carry forward every field the skill does not own. For `root-cause-capa`, this means the escape clock (`escape_clock`, the NCR's `notification_deadline`) is never blanked. For `ncr-writeup` re-run on an NCR, it means the 8D fields are never blanked.
3. Write only the fields the skill knows at that moment, and leave the others null. The Quality Register page has wording for such gaps: null investigation fields appear as *not yet investigated*, and a null `owner` appears as *unassigned*. An owner is never guessed, and the reader never fills one in.
4. Set the two required provenance fields that both skills write. `last_written_by` takes the string `ncr-writeup` or `root-cause-capa`, and `last_written_at` takes a timestamp with zone.
5. Write the complete row back.

After a `root-cause-capa` update, the contract's sample row includes these values, with the escape clock still in place beside the new 8D step:

```yaml
escape_clock: 2026-08-14T09:20:00-04:00
eight_d_step: "D5 drafted; D6 and D8 placeholders"
last_written_by: root-cause-capa
last_written_at: 2026-08-13T15:02:00-04:00
```